**Giving Claude real-time code intelligence for Kotlin**

A developer who wants Claude to get instant diagnostics on Kotlin code, go to the place where something is defined, find the references to it and read type info can look in the Claude marketplace. One plugin listed there offers these four abilities in real time by way of kotlin-language-server. That plugin is named Kotlin LSP.